A team lead reviewing an agent's work suspects that it was given the wrong branch. Her notes do not say which repository was attached to the session, which branch was chosen, or under which path it was mounted.

The Claude API's Get Session Resource endpoint, in the Managed Agents beta, reports those details for a GitHub repository resource. After `GET /v1/sessions/{session_id}/resources/{resource_id}`, three fields answer her questions. In the example response they read:

```json
"mount_path": "/workspace/example-repo",
"url": "https://github.com/example-org/example-repo",
"checkout": {
  "name": "main",
  "type": "branch"
}
```

Here `url` holds the repository's GitHub address and `mount_path` holds the path `/workspace/example-repo`. The `checkout` object has `type` `"branch"` and `name` `"main"`, meaning the main branch. She compares the values in her own response with what the team intended.